**Header names in the TRES Finance bulk transaction upload**

TRES Finance accepts transactions in bulk through a CSV upload, and the first row of that file, the header row, has to follow a fixed naming convention. The convention is recorded in tres-upload-tx-header-validation, a skill in the TRES Finance plugin for Claude Code. The plugin is published as tres-finance-plugin in the anthropics/claude-plugins-community GitHub repository, and this skill's job is to supply the exact column header names that the bulk transaction upload requires.

According to the skill, TRES checks the header row against display names, meaning human-readable labels written with spaces and in title case. It does not check against snake_case keys, the lowercase, underscore-joined names that a program might use for its fields. A file whose headers use the wrong names fails with an error that begins "Missing required column(s):" and goes on to list column names.

The header row that TRES expects is this one:

```
Year,Month,Day,Time,Organizational Wallet,Participating Wallet,Network,Direction,Financial Action,Asset Identifier,Amount,Fiat Value,Fiat Currency,Transaction Hash,Transfer ID,Function Name,Method ID
```

There are 17 names, filling columns A through Q, from `Year` in column A to `Method ID` in column Q. The skill instructs that each one be copied verbatim, with the same spelling, the same spaces and the same title case, because these strings are display names and not field keys. It also instructs that the columns stay in the order shown.